**`~/.claude/rules/` in Claude Code**

`~/.claude/rules/` contains rules, meaning instructions split into topic files, that Claude Code applies to every project on the machine. The format matches the project-level `.claude/rules/` directory. Frontmatter decides when a rule loads. A rule without `paths:` frontmatter loads at session start, and a rule with `paths:` loads on demand for matching files. Personal code style and commit message format are typical conventions to keep here.